Noor's organization confines the shell commands that Claude runs, and she assumes that this carries over to the Linux servers her developers reach over SSH. It depends on two packages.

For SSH remote sessions in Claude Desktop, if the policy has a sandbox or the host's managed settings turn one on, Linux hosts need `bubblewrap` and `socat`. When either is missing, Claude Code's sandbox can't start, and shell commands run outside it unless a setting requires the sandbox.

Noor shouldn't push both packages to every server unchecked, though. She needs to check each host first. If a host doesn't allow user namespaces, or maps her users' logins to a confined SELinux user, installing both packages can make every sandboxed shell command fail.